**Q: I'd love to hand Claude Code a task and stop babysitting it, but I don't want it running wild. I figured the only choice was turning permissions off entirely?**

Turning checks off isn't necessary. The permission mode to reach for in hands-off work is Auto. In Auto, Claude Code proceeds on its own, and a second, separate model called a classifier reviews most actions before they execute.

The classifier's job is to guard intent. It compares what Claude is about to do with what you actually requested and watches for moves that escalate past it. Note two limits: it reviews most actions, not all of them, and it judges intent, so it doesn't confirm that the resulting code works. Auto is one of the modes you reach by pressing shift-tab.